**The `ant apply` workflow**

`ant apply` arrived in version 1.30.0 of the `ant` CLI on September 3, 2026. It creates and updates Claude Platform agents, environments, skills, memory stores, and deployments from files in your repository. The workflow has three steps: describe each resource in a file, run the command, and approve the plan that it prints.

```bash
ant apply
```